# Decision guide: can this project adopt the Anthropic SDK for PHP?

A team that wants to call Claude from a PHP codebase can settle the question by checking four points.

**Is the application written in PHP?** The Anthropic SDK for PHP exists to let PHP applications reach the Claude API. If the code that will talk to Claude is PHP, the library fits the need.

**Which PHP version does it run on?** The minimum is PHP 8.1.0. Anything from that version onward meets the requirement, while an environment on an earlier version does not.

**Where will the team get the code?** The package to depend on is `anthropic-ai/sdk`, published on Packagist. Anyone who wants to read the implementation first can find it in the repository `anthropics/anthropic-sdk-php`.

**Which license applies?** The project is licensed under the Apache License, Version 2.0. Two exceptions matter, because the SDK was previously under the MIT License:

- Versions released before the change from the MIT License remain under the MIT License.
- Third-party contributions merged before that change also remain under the MIT License.

A team that keeps an inventory of dependency licenses should therefore look at which release it uses. For a release that predates the change, the entry is MIT. For a release made after it, the entry is Apache 2.0, with a remark that earlier third-party contributions keep their MIT terms.

When the application is PHP, the runtime is 8.1.0 or newer and these license terms are acceptable, `anthropic-ai/sdk` is the package to choose.